**Accepted ways to declare an MCP server in a directory plugin**

Two declaration styles suit an MCP server in a plugin for the Claude plugin directory: a `command` together with `args`, or a `url`. Packaging the server as a bundle in `.mcpb` or `.dxt` form is treated differently. Fetching that bundle from a URL blocks the submission outright. Otherwise a reviewer has to look at the plugin, and the developer portal's report shows the hold as **Bundled MCP server not inspected**.